Requests such as "cut 1:10 to 1:40" or "trim the first 30 seconds", along with highlight reels and supercuts of moments matching what the user names, go to the `video-clips` skill of VideoDB, a plugin in the Claude marketplace. Assembling a video out of the user's own clips, photos and audio is different work, done on a timeline. Requests of that kind, for example "merge these clips" or "add music and a title", are the stated use of the plugin's `video-editor` skill.